**Can I do anything with Claude Code from my phone?**

You can start tasks and monitor them. The Claude mobile app, available for iOS and Android, is meant for the times when you're away from your computer. It gives you two routes into Claude Code. The first is cloud sessions, which run in the cloud and which you can launch and watch from the app. The second is Remote Control, which lets the app reach a local session running on your own machine in the CLI, Desktop, or VS Code. To set up that second route, run `claude remote-control` or `/remote-control` on the machine.